# Decision guide: a Bundle or Bundle Domain request returned HTTP 400

In the beta Claude Tag organization API, a Bundle holds Bundle Domains and grants access to repositories. Five error codes about Bundles and Bundle Domains share HTTP status 400. The questions below sort them by the value of `error_code`.

**Does the code begin with `bundle_`?** Then ask whether it concerns a count or the place where the Bundle is edited.

- If the code is `bundle_limit_exceeded`, the problem is a count at the organization level. The organization has hit its limit on Bundles.
- If the code is `bundle_on_call`, the API is not the place to make the change, because this Bundle is managed in claude.ai.
- If the code is `bundle_attachment_not_supported`, the cause is an attachment on the Bundle whose editing the API does not support. Changes to that Bundle are possible only in claude.ai.

**Does the code begin with `domain_`?** Then ask whether it concerns how many domains exist or the state of one of them.

- If the code is `domain_limit_exceeded`, the Bundle is full: it has as many Bundle Domains as it can hold. The failed request was a create, since no other kind of request returns this code.
- If the code is `domain_read_only`, the Bundle Domain in question is read-only.

**Which limit was reached?** The two limit codes are easy to confuse. `bundle_limit_exceeded` counts Bundles in an organization, while `domain_limit_exceeded` counts Bundle Domains in one Bundle.